**Q: So the client's name is all I need to give alts-brief to get going, correct?**

Correct. In the Claude for Financial Advisors plugin, the client or household name is the only required input to the alts-brief skill, which prepares an alternative-investments brief before a review.

There are two optional inputs. One is a specific fund or manager, for when you want only part of the book. The other is an as-of or cutoff date, which anchors the "recent activity" portion of the brief to a specific date rather than "latest available". If you give no date, that portion defaults to the period since the last brief, or to the trailing 12 months when this is the first brief.